# Design Note: Where the Boundary of US-Only Inference Lies

Consider a member of a usage-based Claude Enterprise organization that has US-only inference turned on. She asks Claude to summarize a document from a connected Google Drive account. Tracing that request shows which parts the setting covers.

**Inside the boundary: generating the summary.** When Claude's model processes the request and writes the response, that step is inference, and the setting places all of the organization's inference on servers located in the United States.

**Inside the boundary: background work.** Processing that the member never asked for directly, such as giving the conversation a title or handling memory, is also covered.

**Inside the boundary: the other Claude apps.** Coverage does not depend on which app she opens. Usage in Claude Desktop, Claude Code, and the rest of the Claude apps falls under the same setting.

**Outside the boundary: Google Drive's processing.** A connector links Claude to a third-party service, and that service handles data on its own infrastructure. Google Drive's infrastructure may be located outside the United States, and the same is true of Slack or any other connected service. US-only inference does not change where these services operate.

**Outside the boundary: storage.** Where the organization's data is kept is a separate question from where inference runs. Turning the setting on answers only the inference question.

An accurate description of this request, then, is that Claude's model processing happened in the United States. A claim that every system touching the document was in the United States would go beyond what the setting controls.